A mobile developer, Anjali, sees her metrics script throw a missing-key error only on delegated tasks that keep running while she carries on working in Claude Code.

The script is a `PostToolUse` hook (run after a tool call) on `Agent`, the tool that spawns subagents. For a background subagent, the tool returns when the task moves to the background: immediately for a background launch, or at the transition when Claude Code backgrounds a foreground task mid-run. Because of that, `tool_response` has no usage fields. It holds `status: "async_launched"`, `agentId`, `description`, `prompt`, `outputFile`, and `resolvedModel`. Foreground subagents report `"completed"` instead, so she branches on `status`.

```python
import json, sys

resp = json.load(sys.stdin)["tool_response"]
if resp["status"] == "async_launched":
    info = resp["outputFile"]
else:
    info = resp["usage"]
```